The `output_format` parameter is a convenience offered by some Claude SDK methods, `.parse()` being one example. It serves JSON outputs, the structured outputs feature that holds Claude's response to a JSON schema. It is not the canonical name: at the level of the Claude API itself, the parameter is `output_config.format`, which is what you write when calling `messages.create()` directly.

```
output_config: {format: {...}}
```